SEP-2149 is the Model Context Protocol (MCP) Specification Enhancement Proposal that sets governance rules and provides a standardized charter template for the project's collaborative groups. It covers both group types that MCP maintains: Working Groups (WGs) and Interest Groups (IGs). The proposal responds to community feedback that authority was delegated unclearly and that processes were inconsistent from one group to another. SEP-2149 was created on 2025-01-15 and has Final status, so it records the design as accepted and does not reflect changes made after finalization.